**Q: Am I right that Zoom Phone keeps a user's profile, profile settings and policies on separate endpoints, each with a read and an update call?**

Yes. The Zoom Phone API reference in the partner-built Zoom plugin of anthropics/knowledge-work-plugins lists three paths, and each supports `GET` to read and `PATCH` to update. The operation IDs are shown beside them:

```
GET   /phone/users/{userId}                         phoneUser
PATCH /phone/users/{userId}                         updateUserProfile
GET   /phone/users/{userId}/settings                phoneUserSettings
PATCH /phone/users/{userId}/settings                updateUserSettings
GET   /phone/users/{userId}/policies/{policyType}   GetUserPolicyDetails
PATCH /phone/users/{userId}/policies/{policyType}   updateUserPolicy
```

The first pair handles the user's profile, the second the user's profile settings and the third the user's policy details. Only the policy path needs a second parameter, `{policyType}`.